**Q: Base URL and headers for Asana calls in the asana-api skill? And do I need to paste in a real token?**

The endpoint reference in the asana-api skill (asana plugin, anthropics/claude-tag-plugins) roots every Asana REST API endpoint at `https://app.asana.com/api/1.0`. Every request carries two headers, and write requests add a third:

```
Authorization: Bearer ${ASANA_TOKEN}
Accept: application/json
Content-Type: application/json
```

The first two lines apply to all requests. `Content-Type: application/json` is the one that writes add. A real token isn't needed in that skill, because the runtime injects the value of `ASANA_TOKEN`, so a placeholder is fine.